**Someone's in four groups. Quick way to see what they can actually do?**

Use "View effective role," available on Claude Enterprise plans. Go to Organization settings > Members, find the person, open the "⋮" menu on the right side of their row, and select "View effective role." The same option exists for groups under Organization settings > Groups. It shows the combined result of the custom roles involved: every capability, admin permission, and connector, together with the role that grants each one. For members, the option appears only when their role is set to "Custom" and at least one custom role reaches them through a group.